A solo general counsel at a private company has installed the corporate-legal plugin from Anthropic's anthropics/claude-for-legal repository. He needs the directors to approve a new officer without gathering them, and he wonders what wording brings up the right tool.

The plugin's written-consent skill is meant to be used when a user says "written consent", "unanimous consent", "board consent", "consent in lieu" or "UWC", short for unanimous written consent. It also applies when the user simply describes an action that needs board approval without a meeting, so no special term is required.

The skill takes one argument, shown in its hint as `[describe the action needing board approval]`. He can therefore supply a plain description of the officer appointment that the board must approve.